**A past month's split by project isn't always final**

A split by project is the way a month's usage and cost divide among projects in Claude Platform's Usage and Cost Analytics API (beta for reports by project and project tag, header `analytics-usage-cost-2026-08-24`). For a past month, it can be calculated again. Usage from before December 15, 2026 (UTC) that had no project when it occurred can then enter a project for the first time, change projects, or land in the rows with no project. Moved usage takes the tag value that its new project had when the usage occurred, so reports by project tag can change as well.